**Q: I've got a list of plugin marketplaces out of Terraform, and I'd like to know whose each one is. Where's that information?**

Read the `owner` attribute on each item from the `anthropic_beta_plugin_marketplaces` data source in the Anthropic Terraform provider. It identifies the organization, or the member whose personal plugin marketplace it is, through two nested read-only objects.

`owner.organization` covers a plugin marketplace the organization owns, and its nested schema lists no attributes. `owner.user` covers one member's personal plugin marketplace and has a single string attribute, `user_id`, which is the member's User ID. For a personal marketplace, `owner.user.user_id` tells you which member it belongs to.